**I'm new to the AI Governance plugin in claude-for-legal, and two tools look alike to me: the gap check and the policy monitor. Both seem to compare something with our policy. How do I tell which one I need?**

Look at where the change is coming from. Anthropic's `ai-governance-legal` plugin has, in its README's words, "Different tools for different directions of change." The gap check, `reg-gap-analysis`, handles incoming regulations: it diffs a new regulation or guidance against your current policy and practice. The other tool, `policy-monitor`, handles internal practice drift, meaning the distance that opens up between your AI governance policy and what your team does. An outside rule arriving calls for the first, and your own practice shifting calls for the second.